**Claude Opus 4 retirement date? And the successor?**

June 15, 2026 was the scheduled retirement date on the Claude API, and Claude Opus 4.8 was the recommended model to migrate to. Anthropic announced the deprecation of Claude Opus 4, model ID `claude-opus-4-20250514`, on April 14, 2026, which left about two months between the notice and the scheduled retirement. Searching a codebase for that exact ID shows which calls were affected. The same announcement also deprecated Claude Sonnet 4 (`claude-sonnet-4-20250514`) with the same June 15 date, though its recommended replacement was Claude Sonnet 4.6.